Trusting an issuer URL from outside the customer's identity provider is something to verify before relying on a hosted identity platform for a Claude connector. Claude-issued identity assertions, which are signed JWTs, use an issuer URL that belongs to the customer's Claude organization. The platform must also handle the RFC 7523 JWT bearer grant and perform all of the assertion validation checks, not a subset. These are the conditions for using it as the authorization server in Enterprise Managed Auth, offered on Claude Team and Enterprise plans.